**Q: Quick way to check in Python that what Claude's `pdf` skill gave me is really a PDF?**

Read the first 5 bytes in binary mode and compare them with `b"%PDF-"`. The Claude Cookbook's "Introduction to Claude Skills" notebook (October 2025, Skills in beta) does this after downloading. In the code below, `results` is what the notebook's own `download_all_files` helper returns:

```python
for result in results:
    if result["success"]:
        file_path = result["output_path"]
        with open(file_path, "rb") as f:
            header = f.read(5)
        if header == b"%PDF-":
            print(f"PDF file is valid: {file_path}")
        else:
            print(f"File may not be a valid PDF: {file_path}")
```

This is basic validation that looks only at the header bytes. When they don't match, the notebook warns that the file may not be a valid PDF.